Thesis-tracker, an equity-research skill in Anthropic's anthropics/financial-services repository, ends its workflow by producing a thesis summary. The summary is meant to suit a morning meeting discussion, a portfolio review or a risk committee presentation. Its format is concise markdown or a Word document, and it contains three things: the thesis scorecard, recent updates and the current conviction level.